**The `broker` value of `inferenceGatewayOidcAuthFlow` (Claude Desktop on 3P)**

`broker` makes gateway sign-in in Claude Desktop on third-party (3P) run through the OS Microsoft Entra broker: Web Account Manager on Windows or Company Portal on macOS. It can satisfy Conditional Access device and token-protection policies. It does not work on Linux, and it needs Microsoft Entra ID, with `issuer` in `inferenceGatewayOidc` set to `https://login.microsoftonline.com/{tenant-id}/v2.0`. Both keys are deprecated but keep working.

```
inferenceGatewayOidcAuthFlow: "broker"
```